Scheduled tasks, the Claude Cowork feature that runs described work on a recurring schedule, are available on all paid Claude plans: Pro, Max, Ultra, Team, and Enterprise. Two conditions apply in the legacy interface, which is the one whose message box shows **Chat** and **Cowork**. There, scheduled tasks on web and mobile are in beta on Team plans, and on Enterprise plans an owner needs to enable Cowork on web and mobile first.